One DNS ticket is all that the developer of a piano-lesson planner wants to file. Her product page lives at `app.example.com`, and her redirect URI, the address that receives users after they approve a link, lives at `auth.example.com`. She is publishing the planner as a Linked billing app, a beta feature of Claude Platform OAuth, which can require a TXT record that proves control of the homepage's domain.

A proof reaches downward, not sideways. A proven domain covers itself and its subdomains, so `app.example.com` as the homepage leaves `auth.example.com` uncovered: they are siblings. The fix is to set the homepage on `example.com`, on the app's **Appearance** tab or in the **Prove your domain** checklist step. Both hostnames are subdomains of it, so a single proof covers them, and the domain stays proven afterward.